**I hit 429 midway through paging. How long do I wait, and where do I resume?**

*My export loop pages through Claude Compliance API results and got 429 Too Many Requests partway.*

Read `retry-after` on the response. Its value is a number of seconds: wait that long, then retry.

Leave your cursor, the marker of your position in the paginated results, exactly where it was. The retry should ask for the same page that the rate-limited call asked for. If your loop updates the cursor on every iteration regardless of outcome, restructure it so a 429 goes to the wait-and-retry path with the cursor untouched, and move forward only after a successful response.